A contractor delivers a ticketing server, and the client's technical lead assumes the underlying protocol will reject weak or stolen draft identifiers automatically. She is about to strike that item from her acceptance checklist.

She should keep it. The identifiers are explicit state handles from SEP-2567 (created 2026-03-11, Final status), the proposal that removes sessions from the Model Context Protocol (MCP). Its handle security recommendations are guidance, not a protocol requirement, because the protocol has no handle concept to enforce them against. Handles are a tool-design pattern with no schema or wire format, and a value such as `basket_id` is an ordinary string.

The checks therefore belong in the server's own code. If it is authenticated, she looks for validation of `(handle, auth_context)` on every call. If it is unauthenticated, she looks for at least 128 bits of cryptographically secure entropy, no predictable inputs, and a bounded lifetime.